**The three checks of the openshell-policy collector**

The collector `agentpolicy collect-audit` in the openshell-policy reference (anthropics/claude-quickstarts) counts an OpenShell log line as use of a rule only when all three checks hold:

- The line parses strictly in `shorthand.py`: one event, no control characters, exactly one policy token placed last, and no spaces or brackets where the agent's text goes.
- The rule it names belongs to that sandbox's current policy.
- For a connection, the binary is one that the rule lists.

Any other line is dropped. The checks exist because the agent chooses the binary's path, the host and the request path, and these lines decide which grants `promote` keeps and `shrink` removes.